**Q: I'm about to add prompts to my MCP server. Anything I should check before shipping them?**

Five practices apply when creating prompts, the user and assistant message sets that an MCP (Model Context Protocol) server offers to clients:

- Make each prompt relevant to your server's purpose.
- Test the prompts thoroughly before deployment.
- Write clear, specific instructions.
- Design them to work well with the tools you have available.
- Consider what arguments users will need to provide.

Take a prompt named "format" that rewrites a document in Markdown. The argument users need to provide is a `doc_id` identifying the document. The point about tools matters because Claude can use tools to fetch additional data after it receives the prompt, so the instructions should fit what those tools do.